**`unknown_tag_key` on a tag that I'm fairly sure we have. I typed the name from memory of a teammate's message. What now?**

The name you typed probably differs from the real one. In the Claude Admin API for project tags (beta, header `ce-project-tags-2026-10-09`), `unknown_tag_key` is a `400` error that means a name in `tags` isn't one of your organization's tag keys. Tag keys are defined in claude.ai's settings, and every name in `tags` must refer to one of them.

List your tag keys through the Admin API, find the one you want, and copy its `key` exactly into `tags`. If the request contained several tags, the error won't identify the bad name, so compare each name against the list.